A platform architect is choosing where a new agent's code will execute. One team in his company wants the fastest path to launch, while another wants tool execution to run on its own cloud network.

Claude Managed Agents supports both. By default, teams can delegate orchestration and tool execution to Anthropic-managed cloud containers, which Anthropic says makes hosting and scaling simple and gives a faster path to production.

The second option exists because the brain is decoupled from the hands: the harness that calls Claude runs separately from the sandbox where code executes. The hands can therefore live anywhere, including inside a Virtual Private Cloud (VPC). Anthropic offers self-hosted sandboxes for teams that want control over tool execution, so the agent's code, filesystem, and network egress never leave their environment.